Someone browsing the Claude plugin marketplace for a plugin that operates through the GrowthX connector will find one at the address claude.com/marketplace/plugins/growthx. That entry carries the description "GrowthX for Claude" and covers content work such as drafting and editing articles. The plugin listed there is named GrowthX, and the connector is the route by which it carries out the tasks in its listing.